**`ListAgents` and `SendMessage` in Claude Code**

`ListAgents` and `SendMessage` are the two tools behind cross-session messaging, the Claude Code feature for passing text between your sessions. Claude uses `ListAgents` to discover the target session and `SendMessage` to send to it. You never call either tool yourself. Claude can decide to send a message without being asked, and you can also prompt it to send one. The feature requires Claude Code v2.1.224 or later on macOS and Linux, or v2.1.234 or later on native Windows.